Edited history, a model switch and a change of account each get a separate label when the Claude Messages API reports on replayed thinking blocks. Trimming an old tool result yields `prefix_binding_mismatch`. Moving to a model unable to read the block yields `model_binding_mismatch`, and your code is not at fault there. A Claude Fable 5.2, Claude Mythos 5.2, Opus 5.6, Sonnet 5.5+ or Claude Haiku 5.5 block sent by another account yields `organization_binding_mismatch`. These labels are the values of `reason` in `input_transformations`, which requires the beta header `thinking-binding-controls-2026-08-01`.